**The `ccr_session_tags_updated` activity**

`ccr_session_tags_updated` is the Activity Feed entry in the Claude Compliance API that reports tag changes on a Claude Enterprise remote session. Use it because polling the session list by `updated_at` can miss such a change. It has three limits:

* It names the changed tag keys by ID only, without a key's text or any value.
* A move into or out of a project does not record it.
* For a session that a chat continues in, a tag change records `claude_chat_tags_updated` instead.